Mei, an enablement manager at a consulting firm, wants evidence for her quarterly review that what her team rolled out is being used, and that colleagues are producing things with Claude. So far she has only anecdotes. The beta organization analytics resource of the Anthropic TypeScript SDK reports activity for skills and for artifacts through two methods.

`client.beta.organization.analytics.skills.list({ ...params })` issues GET /v1/organizations/analytics/skills, and the result is a `BetaAnalyticsSkillActivitiesPageCursor`. `client.beta.organization.analytics.artifacts.list({ ...params })` issues GET /v1/organizations/analytics/artifacts, and the result is a `BetaAnalyticsArtifactActivitiesPageCursor`. Each page cursor is a paged list of activity records.

```typescript
// client: Anthropic TypeScript SDK client; params: request parameters
const skillActivity = await client.beta.organization.analytics.skills.list({ ...params });
const artifactActivity = await client.beta.organization.analytics.artifacts.list({ ...params });
```

Calling `client.skills.list` would not serve her purpose, since that method calls GET /v1/skills and returns `SkillsPageCursor` rather than skill activity.